**A uniform fleet without an Anthropic sign-in**

A fleet that can be described by a single configuration, or by a handful scoped to device groups, is well served by pushing the complete settings to devices. Where those settings direct Claude Desktop to a cloud provider or gateway belonging to the organization, signing in to Anthropic isn't required. Among the three delivery models for Claude Desktop on third-party (3P), the managed third-party inference setup, this case calls for an MDM profile.